`client.beta().organization().compliance_settings()` gives Anthropic Rust SDK code access to an organization's compliance settings. The resource is in beta and has two methods on one path. `retrieve(ComplianceSettingRetrieveParams)` reads the settings with `GET /v1/organizations/compliance_settings`. `update(ComplianceSettingUpdateParams)` changes them with `POST /v1/organizations/compliance_settings`. Awaiting either method returns `BetaComplianceSettings`.

```rust
// params: ComplianceSettingRetrieveParams -> BetaComplianceSettings
client.beta().organization().compliance_settings().retrieve(params).await
```